# `sshHostAllowlist` and `disableConfigDeprecationWarnings` in Claude Desktop

`sshHostAllowlist` and `disableConfigDeprecationWarnings` are the two managed configuration keys that Claude Desktop v1.40609.0 added on 2026-08-27. The first, marked Beta, is a `string[]` that holds the SSH host allowlist. The second is a `boolean` that hides configuration deprecation warnings. Those names are the MDM keys for plist or registry deployment. In JSON, used for a local file or bootstrap remote configuration, they are nested as shown below. The next release, v1.40609.1 (2026-08-30), brought no configuration changes.

```json
{
  "codeSurface": {
    "sshHostAllowlist": ["<string>"]
  },
  "appearance": {
    "disableConfigDeprecationWarnings": "<boolean>"
  }
}
```